Removing the cost cap from a recurring agent job is reversible in the Claude Managed Agents beta. A developer can create a scheduled deployment (an agent on a cron schedule) without a cap and add one through an update, drop it by updating the field to `null`, and put it back afterwards. Session budgets have different update semantics, so habits formed on sessions do not carry over. The field with this behavior is the deployment's `budget`, which both create and update accept and which `budget: null` clears.